**Every `classic.` event in a Claude Code mod gets the same fields a settings hook reads from stdin, so `classic.PreToolUse` does too, yes?**

`classic.PreToolUse` is the exception. There, the event object `e` describes only the tool call: the tool's name is in `e.tool`, and a built-in tool's arguments are fields on `e`, such as `e.command` for Bash.

On the other `classic.` events, which are settings hook events with the `classic.` prefix added, `e` does have the fields their settings hooks read from stdin. For example, `classic.Stop` provides `e.transcript_path`.

On a Team or Enterprise login or a managed machine, the built-in guard skips `classic.` hooks in a mod you install by default.